`enableArtifact` is the Claude Code setting that can disable the Artifact tool. A `false` from any admin source, meaning remote settings, an MDM or OS-level policy, or a managed settings file, turns the tool off. So does a `false` in the developer's user, project or local settings. No source turns it back on. This behavior requires Claude Code v2.1.242 or later.

```json
{
  "enableArtifact": false
}
```